A cloud environment in Claude Code is a saved configuration that controls three things: network access, environment variables, and setup scripts. Every Claude Code cloud session runs in one. A user who doesn't have an environment yet may get one during onboarding, which can set up an environment named **Default** with **Limited** network access.